A team lead at a game studio watches a Python agent search the codebase for TODO comments. The interface she built prints a line such as `[Using Bash...]` whenever a tool call begins. She now wants to decide which tools the agent may use, and she wonders whether editing the display code would do it.

The display code only reports activity. It listens to stream events, which the Claude Agent SDK yields when `include_partial_messages` is true, and a `content_block_start` event of type `tool_use` tells it that a tool call is starting. Hiding that line changes what appears on screen and nothing else.

Permissions are the Claude Agent SDK feature that controls which tools the agent can use, so that is the feature she needs to configure. Partial message streaming can stay enabled, and it continues to show each tool call as it starts and completes.